The `incident-investigate` checklist in Anthropic's claude-tag-oncall plugin warns that averages hide tails: mean latency barely moves when 2% of requests take 30 s. It directs attention to p99, max and the count of requests over an absolute bound such as >5 s. A second warning concerns success-rate monitors. Many "availability" ratios count only 5xx, so they miss timeouts surfaced as 499/504 at a proxy, 4xx from auth or quota failures, and requests that never arrived. The checklist says to ask what the numerator and denominator literally count.